An aquarium's agent adjusts feeding schedules through the facility's own function, and a keeper confirms each change on a tablet. The listener blocks until the keeper taps a button, which can take a whole tank cleaning.

A Claude Managed Agents (beta) event loop that handles one `agent.custom_tool_use` call at a time has two weak points here. First, every other tool call waits while the keeper decides, including calls from other threads of a workflow run (a background program that runs many agents). Second, the call can close during the wait, for example after an interrupt or when the server archives its thread. A loop like this still runs the tool once the keeper approves.

The server can then refuse the late result, but the schedule has already changed. The developer should account for both effects before placing a human wait inside the loop.